Tomasz maintains a logistics backend and often follows his terminal session from another device. Whenever Claude hands part of the job to a helper, he wants to watch what that helper actually runs, not just learn that it is busy.

He is following Claude Code through a Remote Control client, and the helper is a subagent, a worker inside the session. Claude Code 2.1.251 (August 28, 2026) added live streaming of a foreground subagent's tool calls and results to Remote Control clients.

The condition matters: streaming applied only to subagents running in the foreground. Background subagents, which are the default, still showed status only in that release. If Tomasz sees a status and nothing more, the subagent is probably a background one. For the live feed of calls and results, the subagent has to run in the foreground.